**Idle compaction in Claude Code**

Idle compaction is a feature of Claude Code in the terminal (the CLI). Compacting a conversation means summarizing it. When a user steps away and leaves a long conversation idle, Claude Code compacts that conversation before the prompt cache runs out. The result shows up when the user returns: the next message doesn't have to reprocess the whole conversation. Anthropic announced the feature in the Claude Code changelog entry titled "Claude Code now summarizes long conversations you leave idle".